# `max_tokens: 0` in the Claude Message Batches API

`max_tokens` accepts `0` as its minimum value in the `params` of a request sent to `POST /v1/messages/batches`. The parameter normally caps how many tokens the model generates. Setting it to `0` has a specific effect: the request populates the prompt cache without generating a response.

```json
"max_tokens": 0
```